Thirty dollars has been approved for speed testing a furniture store's assembly-help bot, which runs on the Claude API. The manager who approved it is uneasy anyway, because the last test was described only as "running the benchmark" and she never learned what it touched.

A billed latency run is specified in one line with four parts: what will run, how many requests it makes, roughly how long it takes, and which credential variable and base URL it uses. For the bot, that line might name the current prompt timed beside a shortened one, 60 requests, about ten minutes, and the variable and URL found in the bot's own config or code. Because she already named a budget, she gets only that line, with no further approval question. If she will be away during the run, the same details go in the plan stated before she leaves.